# Briefing: checks before a social-content-engine post goes out

**Subject:** Instructions that Anthropic's social-content-engine skill gives Claude for product posts. The skill belongs to the small-business plugin in the GitHub repository anthropics/knowledge-work-plugins.

**Caption text.** The benefit line is written from the Shopify product description rather than with it. Descriptions are written for a product page, not a feed, so the skill has Claude keep the one concrete thing and drop everything else.

**Scarcity wording.** The phrases "limited stock" and "almost gone" may appear only if the Shopify inventory number supports them. Otherwise Claude is told never to write them.

**Designs with several products.** A product grid or carousel has one image slot for each product. Before generating, Claude lists the slots one at a time and assigns each a specific product with a confirmed `asset_id`, the ID that Canva returns for an uploaded image. A slot left without a product is marked missing, and the owner is asked about it.

**Repeated photos.** Reusing a photo to fill a slot requires asking the owner first. The skill's stated reason is that three identical tiles in a "three products" grid read as a mistake.

**Posts made without Shopify.** When Shopify is not connected, Claude works from the owner's photo folder and whatever the brief states. The skill treats this as a complete path that costs an upload and a typed price. That price must be confirmed with the owner before anything publishes.